**Q: I track background tasks in the TypeScript Agent SDK by adding on `task_started` and removing on `task_notification`. Occasionally a finished task stays on screen forever. Better approach?**

Stop pairing those two events and use `background_tasks_changed` messages (`SDKBackgroundTasksChangedMessage`, Claude Code v2.1.203 or later). The `tasks` array in each message is the full set of live background tasks, not a list of differences. Replace your cached set with every payload. If your host misses an event, the next membership change then corrects the display, whereas pairing leaves the stale entry in place.

```typescript
import { query } from "@anthropic-ai/claude-agent-sdk";

let liveTaskIds: string[] = [];

for await (const message of query({ prompt: "Review these modules in parallel" })) {
  if (message.type === "system" && message.subtype === "background_tasks_changed") {
    liveTaskIds = message.tasks.map((task) => task.task_id);
  }
}
```